Production stops, with no way around it, when a part's only qualified supplier has a quality problem. An alternate source works like insurance against that event, and it is too late to obtain once the plant finds out it is needed. Discovering that a part has exactly one qualified supplier therefore usually matters more than the sourcing package in which the discovery was made. For these reasons, the Claude for Manufacturing plugin's supplier-quote-request skill directs Claude to "flag it loudly."